A team running a customer-support chatbot on the Claude API wants a cheaper configuration. They ran their eval once on two setups, saw one score three points higher, and are ready to declare it the better choice.

That conclusion goes beyond the evidence. In an eval-driven cost search, each setup is a cell: one Claude model paired with one effort level. A single eval run of a cell can say whether it passed or failed the quality floor, but it cannot rank cells. Sampling alone can move one pass by several points. In one recorded example on a small eval set, the swing was about 8 points, with ±6 across repeats.

The team should record each single run as pass or fail against the floor. A three-point lead from one pass could be nothing more than a lucky draw.